**My sync job filters Compliance API local sessions on creation time. How do I also catch older conversations that people picked up again?**

Use `updated_at.gte` on `GET /v1/compliance/apps/sessions/local`, the list of Claude Enterprise sessions on users' machines. The `created_at` filters bound by first activity, while this one bounds by last activity. It returns sessions whose last inference call (a Claude API call made by the client) is at or after the time you give, which suits polling for sessions active since a previous pass.

You can combine it with the `created_at` filters. Adding it changes neither ordering nor pagination, so results remain sorted newest first by `created_at`.